**Our session has ten workflow runs open and the agent tried for an eleventh. No new run showed up. Where did it go?**

It was never created. Claude Managed Agents (beta) limits open dynamic workflow runs to 10 by default, and the server refuses a start made at that limit. The refusal arrives as a `workflow_run.error` event whose `error.type` is `max_workflow_runs_error` and whose `workflow_run_id` is `null`, because no run exists for it to name.

That event is the only place where this error type appears. You won't find `max_workflow_runs_error` in `result.error` on `workflow_run.status_ended`. A client that only tracks events with a run id, or only inspects ended runs, misses these refusals, so handle the `null` id case on `workflow_run.error` explicitly.